**How Claude Desktop authenticates to a bootstrap server**

Bootstrap authentication is the way Claude Desktop identifies itself when it fetches configuration from a bootstrap server, the HTTPS endpoint the organization hosts for that purpose. The app sends one of two things: the signed-in user's bearer token, or request headers that the admin has configured. One case needs handling on the server. When no headers are configured and the user still needs to sign in, the app's first request carries no bearer token, and the server should answer it with `401`.